A podcast hosting service calls Claude from dozens of places in its code to write titles, show notes and chapter lists. The team wants most calls to run in the US, with one nightly batch of tagging calls free to run anywhere. Editing every call site looks tedious.

The workspace setting `default_inference_geo` removes that work. It is the fallback geography for model inference when a request omits `inference_geo`. It must be one of the geos in the workspace's `allowed_inference_geos` list, and a request can override it with any other allowed geo.

The team allows both `"us"` and `"global"` and sets the default to `"us"`. Untouched calls follow the default. The tagging job overrides it, shown here with the Python SDK:

```python
response = client.messages.create(
    model="claude-opus-5-6",
    max_tokens=1024,
    inference_geo="global",
    messages=[{"role": "user", "content": "Suggest tags for this episode: ..."}],
)
```

The parameter needs a Claude 4.6 or later model.